**Can a runaway agent loop blow past the spending limit I set?**

*We're wary of autonomous agents running up a bill. If a Claude Managed Agents session with a budget keeps looping, does it keep spending until someone notices, or does the platform tear it down?*

Neither happens. Ahead of each model request, the platform compares the session's consumed list cost with the budget's cap. If the cap has been reached, the thread that was about to make the request is paused. The session then goes idle with `stop_reason: budget_reached`, and it isn't terminated. Because the check runs before requests, the last request allowed through can be the one that crosses the cap. Raising the budget above the consumed list cost, or removing it, lets the paused work continue. Budget amounts are in cents, so "500" is $5.